A Claude Desktop user who wants to move between dictating a message and using voice mode got a dedicated switch on 2026-08-04. Version 1.25927.0 placed it beside the composer's microphone button in the form of a chevron, and the selection made there is remembered. Starting dictation needed no extra step after that release, because a click on the microphone began it immediately.